**A few quick table questions for the `docx` JavaScript library: how do I set cell margins, mark a header row, and center content vertically?**

Each setting lives on a different object. Cell margins can be set once for all cells with `margins` on the `Table`. A header row is marked with `tableHeader: true` on its `TableRow`. Vertical centering is per cell, using `verticalAlign: VerticalAlign.CENTER` on the `TableCell`. The table example in the docx skill tutorial (docx-js.md), from the resume-generator demo in anthropics/claude-agent-sdk-demos, uses all three:

```javascript
// on the Table
margins: { top: 100, bottom: 100, left: 180, right: 180 }, // Set once for all cells

// on the TableRow
tableHeader: true,

// on the TableCell
verticalAlign: VerticalAlign.CENTER,
```

The margin numbers shown are the values that example uses.